A fitness-class booking platform serves many gyms, each with its own scheduling MCP server. The developer has been saving a near-identical coordinator agent per gym, differing only in the server it connects to.

Claude Managed Agents (beta) offers agent configuration overrides, which are settings passed at session creation. They can replace the MCP servers of the agent that the session runs, so one saved coordinator can point at a different gym's server per session. The replacement also covers the agent's `self` copies, which come from a `{"type": "self"}` entry in a `predefined_agents` list of its `multiagent` block.

Saved helper agents listed by ID are unaffected by overrides and keep the servers in their own definitions. The session's `vault_ids` should include a credential for each server in use so that it can authenticate.